Building an app that runs inside the Zoom client during meetings draws on three skills in order, and the third can be left out. Work begins with the Zoom Apps SDK, moves to authentication, and optionally ends with server-side REST API calls. In the partner-built Zoom plugin's in-meeting apps guide (anthropics/knowledge-work-plugins), this order is called the skill chain: `zoom-apps-sdk` --> `oauth` --> `zoom-rest-api`, with `zoom-rest-api` being the optional one.